**Onboarding a customer who already has a profile**

No new profile is needed when a platform brings an end customer onto Enterprise Frontier Safeguards (EFS) and that customer has a user profile already. The platform takes the profile it has and marks it as eligible. Creating a profile is the path for new end customers only. This is one of the special onboarding cases for companies that serve Claude to their own customers with EFS, which is in beta, on Claude Models on Google Cloud (Google managed).